**How does a downstream skill in Claude for Manufacturing know that something was signed off and isn't still a draft? Does it assume so because the data arrived?**

It assumes nothing of the kind. The plugin's handoff contracts, which set the shape one skill emits and another consumes, treat approval state as part of the payload. Where a chain of skills gates before a handoff, the contract carries who gave the approval and when. The requirement on the receiving side is that a consumer must be able to tell an approved determination from a draft one without inferring it from context. The condition matters: this approval information is called for at handoffs that a chain gates.